A security engineer is spot-checking a newly enrolled laptop. She wants a quick look, inside the Claude app itself, that tells her whether the company's pushed settings are in control.

In a deployment of Claude Desktop on third-party (3P), where a managed configuration activates third-party inference mode, she can open the in-app configuration window at **Developer → Configure Third-Party Inference…**. On a managed device it should open read-only, and confirming this is one of the steps in verifying the deployment.

There is an exception. If the organization's profile deliberately sets nothing but app-behavior keys, the window is expected to stay editable, and that isn't a fault. She pairs this check with the diagnostic report from **Help → Troubleshooting → Generate Diagnostic Report**, where `deployment-mode.txt` shows whether the app runs in third-party mode.